**Q: My Zoom integration looks up the same token's details again and again. What's the advice for cutting that down?**

Cache the token info. Token caching is one of six best practices in the authorization-patterns reference of the partner-built Zoom plugin, which lives in Anthropic's knowledge-work-plugins GitHub repository. The reference words it as "Cache token info to avoid repeated validation calls."

Token info is the data your backend uses to decide what a token may do, including its scopes (OAuth permissions such as `meeting:read`). One example pattern in the reference retrieves it like this:

```javascript
const tokenInfo = await getTokenInfo(accessToken);
const tokenScopes = tokenInfo.scope.split(' ');
```

Keeping that result in a cache lets later permission checks reuse it instead of making another validation call for the same token.